Issuer URLs and signing keys are not shared between Idira Secure Workload Access trust domains; each domain has a separate set. An organization that runs, for example, two trust domains and wants workloads in both to call the Claude API through Workload Identity Federation cannot cover them with a single registration. It needs two, following the rule of one federation issuer per trust domain.